Agent Approval Check, from the anthropics/claude-code-action repository, reports its result in two forms. The first is a commit status named `agent-approval-check`, which is `success` once the number of human approvals reaches `required_approvals` and `pending` otherwise. The second is a sticky comment on the pull request that explains what is still needed. When `agent-approval-check` is marked as a required status check on protected branches, GitHub refuses to merge the PR until that status is green.